**Worked example: three papers and a scan with PDF Token Saver**

Suppose a graduate student is preparing for a seminar with three papers, each available at a PDF link, plus a scanned handout. Her PDFs have been using up her usage limit in Claude, so she looks at PDF Token Saver, a plugin in the Claude marketplace on claude.com.

She starts with what the plugin contains. Its listing names two parts: Pagespool for MarkItDown, shown as connecting to `api.pagespool.com`, and a component called `pdf-token-saver`.

Next she compares her situation with the description of `pdf-token-saver`. It gives four purposes: to summarize a PDF link, to read a paper or report, to answer a question about a PDF, and to save tokens when PDFs use up the usage limit. (Tokens are the units used to count the text a model handles.) Reading papers and saving tokens both match what she needs.

For the papers, she follows the listed method of pasting the links and asking her question, such as how the three authors' conclusions differ. Multiple links are in scope, because the description reads: "Use for every link to a PDF, one or several, and to read an attached scan." That same sentence covers her handout, which she attaches.

As for the saving, the listing's claim is that having Claude read a linked PDF's text takes roughly half the tokens of an attached PDF. That number is an average, and her three papers may not match it.